`attachments` and `thinking` add material to a `Turn`, the transcript entry in the hillclimb state schema (v2) for the Claude API skill's eval reports. `attachments` lists artifacts produced or consumed at that turn, such as files the model wrote or generated plots, and the report renders them below the turn's content. `thinking` holds an assistant's extended thinking, shown as a collapsible block.

```json
{
  "role": "assistant",
  "content": "The plot is ready.",
  "thinking": "A bar chart fits this data.",
  "attachments": [{"kind": "image", "ref": "plot.png"}]
}
```